**Q: I'm writing a Claude Code skill and want certain tools out of Claude's reach while it runs. Do I have to spell that out in the instructions and hope for the best?**

There is a dedicated field for it. Claude Code 2.1.152, released May 27, 2026, let skills set `disallowed-tools` in their frontmatter, the metadata block at the top of the file. The tools named there are removed from the model while the skill is active.

The removal is tied to the period in which the skill is active. Slash commands gained the same ability in that release, so `disallowed-tools` works in a slash command's frontmatter as well as in a skill's.